Anthropic's Sales Team is the contact for questions about zero data retention (ZDR), the arrangement under which Anthropic does not store inputs or outputs except where needed to comply with law or combat misuse or harm. This applies to customers of Claude Platform and of Claude Code on an Enterprise plan, and it holds both for current customers and for prospective ones. ZDR itself is subject to Anthropic's approval.